Hannah administers developer tools for a game studio. Her company-wide rules for Claude Code live on a wiki page, and she asks each team to copy them into its own repositories. The copies drift apart within weeks.

Server-managed settings are the Claude Code feature for her job. They are organization policy delivered from the admin console, so Hannah uses the console to distribute the studio's policy instead of relying on teams to paste it.

They differ from two nearby features. A SessionStart hook is setup committed to a repository, which suits one project's dependency installs. A cloud environment configures what a cloud session runs in: network access, environment variables, network secrets, and a setup script. Policy for the organization is the role of server-managed settings.